With one afternoon to demo meeting notifications, a startup's only engineer wants to know which way of receiving Zoom events takes less setting up.

According to the comparison in the Zoom plugin's guide "Retrieve Meeting Details and Subscribe to Events" (anthropics/knowledge-work-plugins), webhook setup is simpler and needs just an endpoint URL, the address to which Zoom sends an HTTP request for each event. WebSocket setup is more complex because S2S (Server-to-Server) OAuth is required.

The extra work shows in the guide's WebSocket pattern. The engineer would create a Server-to-Server OAuth app in the Zoom Marketplace portal, configure a WebSocket Event Subscription, get its subscription ID, and authenticate the connection with an access token. Webhooks suit the tight schedule on setup alone, but the same comparison notes that they have higher latency and require a public endpoint plus signature verification.